**My streaming loop finished. Where is the message object?**

I switched from a plain call to `client.messages.stream()` in the Claude API Python SDK. The text prints nicely, but all I hold afterwards is a pile of strings. I need the whole reply, usage numbers included, for my logs.

**Answer:** The stream object gives it to you. Once the loop over `stream.text_stream` ends, call `stream.get_final_message()` while you are still inside the `with` block:

```python
with client.messages.stream(
    model="claude-opus-5-6",
    max_tokens=64000,
    messages=[{"role": "user", "content": "Summarize chess openings"}]
) as stream:
    for text in stream.text_stream:
        print(text, end="", flush=True)

    final_message = stream.get_final_message()
    print(f"\n\nTokens used: {final_message.usage.output_tokens}")
```

`final_message` is the complete message, and `final_message.usage.output_tokens` is the number of output tokens.